A marketing manager is replacing her laptop and exports her Claude Desktop data. A colleague asks for a copy of the export to reuse her setup, so she asks IT what the file holds.

Claude Desktop v4.23118.0 (2026-11-05) extended the managed key `claudeAiImport`: with `exportEnabled`, an export also held attached files, projects and their files, memory, scheduled tasks, saved skills, uploaded plugins, some app preferences and local MCP servers.

Passwords or API keys that appear in those items are included in the export. An API key pasted into a project file or a saved skill travels with it. Sign-ins are not exported, and neither are the variable values of the local MCP servers.

IT advises her to keep the export to herself. The matching Import, available with `enabled`, brings these items in only once the user confirms that the export is their own.